Client arguments reach a Rust Model Context Protocol (MCP) tool method as plain variables through a pattern in the method's parameter list. The example `rmcp` weather server binds `state` this way in `get_alerts`, and binds `latitude` and `longitude` in `get_forecast`. Both methods have the return type `Result<CallToolResult, ErrorData>`. The type being destructured around each request struct is `Parameters`:

```rust
async fn get_forecast(
    &self,
    Parameters(MCPForecastRequest {
        latitude,
        longitude,
    }): Parameters<MCPForecastRequest>,
) -> Result<CallToolResult, ErrorData>
```